**Viewing spend limit increase requests from a terminal**

For a quick look at spend limit increase requests from a shell, put your key in the `ANTHROPIC_API_KEY` environment variable and run the command below against `api.anthropic.com`. The double quotes around the `Authorization` header let the shell expand the variable after `Bearer`.

```bash
curl https://api.anthropic.com/v1/organizations/spend_limit_increase_requests \
    -H 'anthropic-version: 2026-10-21' \
    -H "Authorization: Bearer $ANTHROPIC_API_KEY"
```

The command issues a GET to the Claude API endpoint named List Spend Limit Increase Requests.